Finding out which endpoints exist and learning how to orchestrate calls are two jobs that the partner-built Zoom plugin for Claude assigns to different places in its rest-api skill. Orchestration patterns belong to the `examples/` folder, but path names should not be taken from there as canonical. For discovering and inventorying Zoom Virtual Agent API endpoints, the place to go is the reference file `virtual-agent.md`.